One project can show up twice when you combine results from the two project endpoints of the Claude Enterprise Analytics API, `/v1/organizations/analytics/projects` and `/v1/organizations/analytics/apps/chat/projects`. The two rows carry different IDs, and the API offers no field to join them. One is the archived classic project, which keeps its chats, and the other is a newly created project with a `chan_` ID. This pairing results from upgrading a classic project to the new projects experience.